**The warning about test-only traffic on a fresh EFS workspace is meant for organizations without zero data retention, right? We've had that arrangement for a long time and planned to skip it.**

Don't skip it, because the warning covers you too. With Enterprise Frontier Safeguards (EFS), a beta feature, on Claude Models on Google Cloud (Anthropic managed), there's a gap between choosing your bucket for a workspace and that choice taking effect. In that gap, Sealed Safety Data might go to Anthropic-managed storage, and a Legacy Zero Data Retention (ZDR) arrangement makes no exception to this.

A Legacy ZDR organization therefore starts the same way as any other: the new workspace gets only test requests, and those requests carry no sensitive data until the bucket selection has taken effect.